Every commit to Yuki's Claude Code plugin produces a zipped build from her CI pipeline. To test one, she downloads it in a browser, finds the file, and points Claude Code at it.

The `--plugin-url` flag removes those manual steps. Passed to `claude` from the shell with the address of a `.zip` archive, such as a CI build artifact, it has Claude Code download the archive at startup and load the plugin for one session:

```bash
claude --plugin-url https://example.com/my-first-plugin.zip
```

To load several archives, Yuki either repeats the flag or passes the URLs space-separated in one quoted argument:

```bash
claude --plugin-url "https://example.com/a.zip https://example.com/b.zip"
```

The flag should point only at archives she controls or trusts. Her own pipeline's artifacts qualify, while a link from a stranger does not.